**Building a terminal display for Claude's streamed output. My code reads a top-level `text` field from each event and finds nothing. Wrong path?**

Yes, the text sits one level down. In a Claude Messages API Server-Sent Events (SSE) stream, generated text arrives in `content_block_delta` events, inside a `delta` object whose `type` is `text_delta`. The field you want is `delta.text`:

```
event: content_block_delta
data: {"type":"content_block_delta","index":0,"delta":{"type":"text_delta","text":"Hello"}}

event: content_block_stop
data: {"type":"content_block_stop","index":0}
```

The `index` says which content block the text belongs to. A `content_block_stop` event with that same `index` closes the block, which tells your display that block 0 is finished.